Release notes at an outdoor gear retailer are generated whenever a Claude add-on gains a newer build. Store staff complain that the notes sometimes describe changes they cannot see yet.

A waiting version explains the gap. With content scanning on, a version saved in claude.ai or stored by a Git synchronization on an unpinned organization-owned Claude Enterprise plugin might wait for its content scan. It is stored, the version members are served stays the same, and `latest_version_id` differs from `served_version_id`. If it does not wait, it is served at once.

Other plugins are affected too. On a member-owned plugin, versions from those two origins can wait in the same way, and on a plugin pinned to a version, one saved in claude.ai can wait.

The generator should read the plugin through the Plugins API (`GET /v1/organizations/plugins/{plugin_id}`) and describe the version named by `served_version_id`.